An IT lead has approval to give staff Claude Desktop connected to the company's own inference provider. His first draft of the plan has technicians entering settings by hand at every desk, and he wants to know what else is possible.

Claude Desktop on third-party (3P) is the standard app plus a managed configuration, and for a rollout that configuration reaches devices in one of three ways:

- **Enterprise Admin Console**: settings live in a console that Anthropic hosts, and the app downloads them when a user signs in with a work account.
- **MDM profile**: the full configuration is exported as a profile and deployed to devices.
- **Bootstrap server**: devices get a minimal profile with only the bootstrap keys, and an HTTPS endpoint that the organization operates returns each user's configuration at sign-in.

He picks whichever fits his organization before the app is installed.